`anthropics/prompt-eng-interactive-tutorial` is a GitHub repository from Anthropic that teaches the fundamentals of prompt engineering interactively and with many examples. It carries one warning: the tutorial was written for Claude 3 models. Wherever its advice and the advice in Anthropic's "Prompting best practices" page differ, "Prompting best practices" is the one to follow. The tutorial is found at `https://github.com/anthropics/prompt-eng-interactive-tutorial`.